At a farm-management software company, four complaints reach the same engineer in one week. The crop-advice chat resends identical reference text and costs too much. The weather summarizer is good but slow and pricey. Nobody knows which model the new pest-report feature should use. One long agent run on Claude Managed Agents spent far more than planned.

Each complaint has its own Claude Platform control:

- **Prompt caching** suits the chat, because it cuts spend on repeated context at no cost to quality.
- **Effort** suits the summarizer, because lowering it trades intelligence for latency and cost within one model.
- **Model choice** settles the new feature by weighing capability, speed and cost across the Claude model family.
- **A session budget** puts a hard dollar cap on a Managed Agents session. Its amount is in cents, so "500" is $5.

Only prompt caching is a free win; the other three are tradeoffs.